A travel company's Model Context Protocol (MCP) tool compiles a large itinerary. Farah, its developer, currently exposes two tools, one that asks about dates and budget and another that starts the slow search, because she assumed a single call could not do both.

One `tools/call` can do both if it supports Multi Round-Trip Requests (SEP-2322) and the MCP Tasks Extension (SEP-2663, created 2026-04-27). The two may be used in sequence:

1. The server sends one or more `InputRequiredResult` exchanges, which gather input synchronously.
2. The server then returns a `CreateTaskResult`, which hands off to asynchronous execution.

From that point the client polls the task with `tasks/get` for the eventual result. Farah can merge her two tools into one that asks first and searches afterwards. SEP-2663 is a Final historical record and does not reflect protocol changes made after finalization.